**I keep filtering the event stream for some special memory event type and find nothing. How do I see my self-hosted agent saving memories?**

Look at the regular tool events. In a self-hosted Claude Managed Agents session, a memory is a file in a store directory under `/mnt/memory/`, and the agent touches it with the everyday file tools: `read`, `write`, `edit`, `glob` and `grep`. Each memory read or write therefore appears in the event stream like any other tool call.

The wiring comes from `EnvironmentWorker`, the SDK worker for Python, TypeScript and Go. It puts every store directory into the file tools' `allowed_roots`. Stores that the session attached with `access: "read_only"` are also added to `read_only_roots`.